"Confirm Lifecycle Order", step 3 of the Contact Center iOS preflight runbook in the partner-built Zoom plugin for Claude, sets out four stages for a Zoom Contact Center integration:

1. Initialize the SDK context early.
2. Get the channel service and register listeners/delegates before taking actions.
3. Authenticate or log in where required.
4. Start or fetch the channel UI and handle engagement status transitions.

Authentication is the only stage that the runbook marks as conditional.